**Getting a long-lived token for CI and scripts**

CI jobs and scripts that use Claude Code can be given a long-lived OAuth token. One detail matters when creating it: the token appears in the terminal and isn't saved by the command that generates it, so it has to be copied from there. The Claude Code command that produces this token is `claude setup-token`.